**Our team adds plugins to the same marketplace every week, and I'm tired of setting org-wide availability on each one. Is there something that new plugins just pick up?**

Set the marketplace's `default_installation_preference` through the Claude Enterprise Plugins API, using `POST /v1/organizations/plugin_marketplaces/{marketplace_id}`. Any plugin in that marketplace that lacks its own organization-wide setting reports the default as its `organization_installation_preference`. Plugins added afterward are covered too, so next week's additions need no extra call.

The default can be set on `manual` marketplaces and on synchronized ones that are connected to a repository. The marketplace has to be organization-owned: trying it on a member's personal marketplace returns `403`. A plugin that already has its own organization-wide setting does not take the default.